Eager to begin, a graduate-trained protein engineer has his project's structures lined up for his very first design session. The guide for Binder Gauntlet, the de novo miniprotein binder skill in Anthropic's `anthropics/life-sciences` marketplace, tells him to set them aside: "On your first run, bring nothing of your own."

The first run uses the public sample target described in `sample/README.md`, the IgV domain of human PD-L1 (UniProt Q9NZQ7, residues 18–132). The sample includes a small public reference panel and four public Protein Data Bank entries: the domain alone, its complex with PD-1, its complex with an engineered high-affinity PD-1, and its complex with a therapeutic antibody fragment.

After cloning the repository to `~/life-sciences`, he fetches the sample from inside his working folder:

```bash
sh ~/life-sciences/binder-gauntlet/sample/fetch-sample.sh
```